**Gmail connector: reading attachments**

The Gmail connector lets Claude read an email's attachments, up to 12 MB each. Two conditions apply: the chat must have code execution and file creation turned on, and your organization's settings must not prevent it. When both hold, you can ask Claude, for example, to summarize the PDF attached to an email.